**`messages` ends on a server tool result, no token attached, 400. Why?**

With Resumable Messages (beta) enabled, the Claude API returns `resumption_token_required` for a tokenless request whose `messages` ends in any of these: a server tool call, a server tool result, or a `thinking` block that is incomplete. Yours matches the second case.

Message threads have one more trigger. A continue request made from a paused response gets the same 400 code when it has no token and its `messages` is empty.

In each of these cases, attach the resumption token and send the request. If you have no token, continue without one: start the turn again without its blocks, or prepare the turn and add a `user` message after the complete blocks.